While sizing hardware for an agent that annotates tournament games, the developer of a chess-coaching app assumes that running it "on our server" means hosting everything, including the logic that decides the agent's next step. He begins sketching that logic himself.

He can drop the sketch. A self-hosted sandbox in Claude Managed Agents, an environment created with `config.type: "self_hosted"`, moves tool execution and nothing more. The agent loop stays on Anthropic's orchestration layer. His container is where bash, file operations and code run, so the chess engine and its analysis scripts execute on his machine.

The two halves exchange data. When the agent runs the engine through bash, the command and its output pass through Anthropic's control plane, because the model has to see the result to continue. The `web_search` and `web_fetch` tools do not move either: Anthropic's servers run them for both `self_hosted` and `cloud` environments.